**Questions and answers about the Cowork Session Fixer plugin for Claude Cowork**

*Claude Cowork keeps giving me an RPC error saying a process with some name is already running. Is there anything in the Claude marketplace for this?*

Yes. The Claude marketplace lists a plugin called Cowork Session Fixer that targets exactly this problem. Its listing describes it as a fix for the "RPC error: process with name already running" bug in Claude Cowork. According to that description, the plugin works by detecting orphaned session processes, meaning processes left over from a session, and then clearing them. The listing carries an "Add to Claude" button for adding the plugin. If the message on your screen matches that wording, Cowork Session Fixer is the plugin written for it.

*I use a Windows laptop at work and a Mac at home. I had the impression that Cowork Session Fixer was a Mac-only tool, so would I need something else for the Windows machine?*

That impression is mistaken. The marketplace listing for Cowork Session Fixer says that the plugin "Works on Windows and macOS," so both of your computers run a system that it names. The listing describes one job for the plugin alongside that platform statement: fixing the "RPC error: process with name already running" bug in Claude Cowork by finding orphaned session processes and clearing them. Windows and macOS are the two operating systems that the listing mentions.

*The skill inside Cowork Session Fixer is called fix-stuck-session, correct? And when is it supposed to be used?*

Correct. The Cowork Session Fixer plugin includes a skill named `fix-stuck-session`, and its description says that it fixes the "RPC error: process with name already running" bug in Claude Cowork. The same description says to use the skill when a user reports certain symptoms. Among the phrases it lists are "process already running", "RPC error" and "session won't load". Those phrases include fragments of the error message as well as a plain complaint about a session that fails to load, so the description covers a user who reports the trouble in Claude Cowork without quoting the full error text.